Devon runs an agent on a machine that he does not want tied to an open connection, so he would like the MCP server to call him back whenever an incident is created. He wonders who makes the signing secret and in what order the setup happens. Webhook mode in the MCP Events extension (SEP-3415, created 2026-10-05) fits, and the non-normative client SDK guidance gives the sequence.

First, the client SDK generates a secret with the `whsec_` prefix. Second, it registers that secret, or the input used to derive it, with the gateway that will receive the POSTs. Only then does it call `events/subscribe` with `delivery: {url, secret}`. The response contains an `id` that the server derives, and that `id` is what routing uses. Devon therefore does not invent a subscription identifier himself; the client supplies the secret and the server supplies the `id`.